**I assume my Carrefour Club perks don't count if I shop via the Carrefour plugin in Claude. Right?**

That's not what the Carrefour plugin's listing in the Claude marketplace says. It states that users benefit from their Club advantages and build up loyalty credit on every shop. The French wording is "Budget maîtrisé : profitez de vos avantages Club et cagnottez à toutes les courses." Here "cagnottez" means accumulating credit, and "à toutes les courses" means on every shop. The heading "Budget maîtrisé" ("budget under control") shows how the listing frames the point: Club advantages and loyalty credit are presented as a way to keep spending in check.